Elena, a release manager, left Claude Code checking a deployment repeatedly overnight. By morning the checks have ended, and this notice is waiting:

```text
This session restarted 12m after its next /loop wakeup was due, so that wakeup will not fire. The loop stays stopped until Claude schedules it again: reply to continue it.
```

She was running a self-paced `/loop`, where Claude schedules each next wakeup, in a background session. The session's process ended while the loop was waiting, and the wakeup came due before the next process started. A missed wakeup doesn't fire late, so the loop stopped. Versions before v2.1.295 stopped it without any notice.

To continue, Elena replies to the session with something like `keep the loop running`. Claude reads the notice along with her reply and can schedule the next wakeup. If she's finished, no action is needed.